**Q: For error handling on federation issuer updates in the Claude API, is checking the status code enough, or is there a specific code I should look for?**

There is one specific code to handle. Besides the general HTTP errors that any Claude API method can return, Update Federation Issuer (`POST /v1/organizations/federation_issuers/{federation_issuer_id}`) can return HTTP 403 with the code `sandbox_egress_restricted`. The code is the value of `error.details.error_code` in the response body, so read that field when you receive a 403. Two other statuses have known causes on this endpoint: HTTP 400 comes back when the issuer, your registered external OIDC identity provider, has been archived, and HTTP 409 when the new `name` is a duplicate within the organization.